**The "too large to read" 400 in the Compliance API**

The "too large to read" error is a 400 that the Claude Enterprise Compliance API can return for one page of a very large local session, meaning a session that ran on a user's machine. It comes from `GET /v1/compliance/apps/sessions/local/{session_id}/messages`, and the failed request should not be retried. When that request used `order=desc`, start the session over from its first page, oldest first, with neither `order` nor `page`. Set the client's request timeout to 5 minutes or more for that read.